When a car rental company dissolved its kiosk team, an administrator was asked to take away everything that Claude could change for that team in Slack. He looked for a delete call for each repository.

Removal works through an update instead. The access comes from a Claude Tag Bundle, which holds a write access list and a read-only list of GitHub repositories. To drop one repository, send its list without it. To clear a list, send it empty, as this Python call does for write access:

```python
client = anthropic.Anthropic()

client.beta.organization.claude_tag.bundles.repositories.update(
    "capp_011CZkZjLP1cWxj5EtMmdgbq",
    repositories=[],
)
```

The read-only list stays unless it is sent too. Before removing anything, he should check for access that the removal leaves, such as access through another Bundle. The Claude Tag API is in beta and available only to Claude Enterprise organizations.